An engineer at a help desk software company adds up the tokens his ticket-investigation agent sends to the Claude API. His loop resends the full conversation on every request, so his tally passes the allowance he set, yet `claude-opus-5-6` keeps working. He suspects a bug.

The mismatch follows from how task budgets count. A task budget, in beta under the header `task-budgets-2026-03-13`, gives Claude an advisory token allowance with a server-side countdown. That countdown reflects tokens Claude has processed in the current agentic loop. It does not charge again for tokens resent between requests; it decrements by what is new, meaning generated tokens and content Claude has not seen before.

A client that sends the whole history on each follow-up request might therefore count differently from the budget Claude is tracking. The recommended approach is a generous `total` that the model regulates itself against.